Put a date on the calendar when you operate an MCP tunnel in Claude Enterprise, because nothing in the tunnel stack will renew its certificate authority (CA) for you. Teams that provided their own CA together with its key must be done with more than 90 days still remaining. In the other cases, the work has to end before the expiry date itself. Missing the expiry means failed requests until the CA replacement is carried out.